**Auto mode for Claude Opus 4.6 and Sonnet 4.6 (Claude Code 2.1.328)**

Auto mode, one of Claude Code's permission modes, was added in version 2.1.328 for Claude Opus 4.6 and Sonnet 4.6 on Amazon Bedrock, Google Cloud's Agent Platform, Microsoft Foundry and the Claude apps gateway. Interactive sessions that have no permission mode start in it. The same release changed plan mode and Bash prompts for these two models on third-party providers to use and offer auto mode, as on newer models. The `disableAutoMode` setting turns both of those off.